An M&A vice president wants the deal history on a company profile to stand out from the ordinary financial tables, and he asks how the generated script can give one table a different heading row.

In the S&P Global plugin's tear-sheet skill (anthropics/financial-services), `createTable(headers, rows, options)` takes `headers` as a string array and `rows` as an array of string arrays. It has two optional options: `accentHeader` and `fontSize`, which defaults to 17 half-points, or 8.5pt.

```javascript
createTable(headers, rows);                          // D6E4F0 fill, black bold text
createTable(headers, rows, { accentHeader: true });  // 2E75B6 fill, white text
```

With `accentHeader` set, the header row gets the ACCENT fill 2E75B6 and white text. Without it, the row has D6E4F0 fill and black bold text. The skill tells Claude to pass `{ accentHeader: true }` for M&A activity tables in the IB/M&A template.